`claude --version` shows which Claude Code version is installed. On Team or Enterprise plans, where computer use is in public beta, the CLI's `computer-use` MCP server needs v2.1.336 or later. That server lets Claude open and control apps on macOS. If the reported version is older than v2.1.336, update Claude Code.

```bash
claude --version
```